**Deleting a Claude user profile with AWS credentials**

A team holding an AWS access key ID, secret access key, session token, region and workspace ID can remove a user profile by signing the curl request with SigV4, the AWS request signing scheme. Once the profile's ID is no longer being sent, it runs:

```bash
curl https://aws-external-anthropic.$AWS_REGION.api.aws/v1/user_profiles/$USER_PROFILE_ID \
    -X DELETE \
    -H 'anthropic-version: 2026-10-21' \
    --aws-sigv4 "aws:amz:$AWS_REGION:aws-external-anthropic" \
    --user "$AWS_ACCESS_KEY_ID:$AWS_SECRET_ACCESS_KEY" \
    -H "x-amz-security-token: $AWS_SESSION_TOKEN" \
    -H "anthropic-workspace-id: $ANTHROPIC_AWS_WORKSPACE_ID"
```

This is the Claude Platform on AWS form of the Delete User Profile endpoint.